**Field guide: three living artifacts and what keeps each one current**

Kevin Martin's article "How the Claude Code team uses Artifacts" uses the term living artifact for something Claude has made that stays useful as long as the work it supports. It gives three examples, each kept fresh by scheduled work from Claude or by live data from connectors.

**The tracker**
- *Users:* the Claude Code team.
- *Role:* It is what people point to when discussing where a project or program stands. Action items are referred to by number, and every weekly recap links back to it.
- *Kept current by:* routines in Claude Tag, a routine being a task that Claude runs on a schedule. The team logs every change, so it has a history of how things shift.

**The standing dashboard**
- *Built by:* the Data Science team, with Claude Data, when a product launches.
- *Role:* It tracks KPIs and trend lines and becomes the team's reference for what it knows about the product.
- *Kept current by:* live data pulled through connectors. When the team wants to follow another metric, it asks Claude to add it.

**The personal review queue**
- *User:* one engineer who reviews a lot of critical changes.
- *Role:* It lists every change waiting for that engineer's review and shows each change's before-and-after states, including small videos of the UX flows.
- *Kept current by:* Claude, using scheduled tasks (formerly routines, in research preview).

The tracker and the dashboard serve a group, while the review queue is kept by a single engineer for their own reviews.